For two days, the developer of a garden layout designer has hunted for the option that makes Claude Opus 5.6 narrate its reasoning line by line. Streaming is on and `display` is `"summarized"`, yet users see nothing for a while, and only then does the explanation of plant spacing appear.

There is no such option in the Claude API. On Claude Opus 5.6 and Claude Sonnet 5.6, each `thinking` block's summary arrives after the reasoning in that block ends, and no request setting changes that. The expected stream has a pause with no text, followed by the summary in `thinking_delta` events:

```sse
event: content_block_delta
data: {"type":"content_block_delta","index":0,"delta":{"type":"thinking_delta","thinking":"Check sun exposure, then space the beds."}}
```

The interface should plan for that quiet stretch. Thinking titles (`display: "titles"`) can replace summaries when users need to see what Claude is working on.